**Do the 90-day and 5-year figures apply to every Claude Enterprise MCP tunnel?**

*I keep seeing "90 days" and "5 years" quoted for tunnel certificates. Are they universal?*

No. Both figures describe certificates that the setup component of the tunnel stack creates. In that arrangement, the server certificate, which identifies your proxy to Anthropic, lasts 90 days, with renewal scheduled by the Helm chart or by you on Docker Compose. The certificate authority (CA) that signs it lasts 5 years, and you replace it using a new setup token from an Owner.

A tunnel that runs on your own certificates has different upkeep and needs no setup token. Before copying those numbers into a maintenance calendar, confirm which way your tunnel's certificates were created.